# How to let users share skills with a group on Claude Enterprise

Group sharing lets a user in a Claude Enterprise organization pass a skill to an entire group instead of naming colleagues one by one. Some settings have to be in place first.

1. Have an admin enable the **Share with groups** toggle, which is off by default.
2. In the visibility settings of the group that will receive skills, have an admin turn on **Share resources with this group**.
3. If the organization uses custom roles, enable the **Share skills with groups** capability for the role held by the people who will share.

One configuration rules this out. When the Primary Owner has applied the HIPAA configuration to Claude Code (local mode) and Cowork (local mode), members can't share skills with a group, and no setting turns that on.

**What happens once it is on.** Any user can share a skill with a group, and no owner approval is involved. Recipients can disable a group-shared skill but can't delete it, whereas a skill shared peer-to-peer can be deleted.

**Where recipients look.** Customize > Skills has three sections. The skill arrives in **Shared with you**, grayed out until the recipient enables it. It isn't under **Personal skills**, which holds what the user created or uploaded, or **Organization skills**, which holds owner-provisioned and published skills that users install from the directory.

**How to confirm the share.** The audit log and the Compliance API record it as a `role_assignment` event. The event shows who shared the skill or plugin, with whom, and whether the share was peer-to-peer, to a group, or organization-wide (skills only). The contents of the shared item aren't recorded.